**Avoiding a hard-coded list of backup models**

Model IDs written into an app have to be kept current by someone. A team that would sooner skip that upkeep can let the Claude Messages API choose the backup each time a request is refused. The API goes by the category of the refusal and uses the model Anthropic recommends for it, and when no recommendation exists the request remains refused. The setting is `fallbacks="default"` in Python SDK syntax, part of server-side fallback, and it goes with the `server-side-fallback-2026-07-01` beta on each request.